**Preparing to get a defensive security product approved by Anthropic**

Before seeking approval for a defensive security product whose customers can't direct Claude or view its raw output, a vendor gathers several items. It writes up the product's function, its users, and the way customers interact with it. It collects links to the product and may add supporting materials if it wishes. It also identifies a security contact and records the name and title of the company officer signing off. Together these make up the constrained product application in the Cyber Verification Program (CVP), open for Defense Access with data retention on.